`code-quality` is the sample plugin used as the standard template in `example-plugins.md`, a reference file of the create-cowork-plugin skill in Anthropic's knowledge-work-plugins repository. It combines domain knowledge, user-initiated actions and external service integration. The plugin has three skills, `coding-standards`, `review-changes` and `fix-lint`, and keeps a `.mcp.json` file at its root.

```
.claude-plugin/plugin.json
skills/coding-standards/SKILL.md
skills/coding-standards/references/style-rules.md
skills/review-changes/SKILL.md
skills/fix-lint/SKILL.md
.mcp.json
README.md
```